# Design note: a token panel for Claude dreams on Google Cloud

**Goal.** Show token consumption for dreams, the asynchronous jobs in Claude's Dreams API that read a memory store and past sessions and write a reorganized store. The API is in beta and research preview, so field shapes may change without a deprecation period.

**Creating dreams.** The service uses Google Cloud (Anthropic managed). The workspace ID belongs in the URL path, and authentication uses a gcloud application-default access token:

```bash
curl https://claude.googleapis.com/v1/projects/$ANTHROPIC_GOOGLE_CLOUD_PROJECT/locations/global/workspaces/$ANTHROPIC_GOOGLE_CLOUD_WORKSPACE_ID/invoke/v1/dreams \
    -H 'Content-Type: application/json' \
    -H 'anthropic-version: 2026-10-21' \
    -H 'anthropic-beta: dreaming-2026-04-21' \
    -H "Authorization: Bearer $(gcloud auth application-default print-access-token)" \
    -d @dream.json
```

The file `dream.json` holds the request body with `inputs` and `model`.

**Columns.** A dream's `usage` object has four int32 numbers, and each gets one column.

| Label | Field | Meaning |
|---|---|---|
| Uncached input | `input_tokens` | Input with no prompt cache read or write |
| Cache writes | `cache_creation_input_tokens` | Input stored in the prompt cache, 5-minute and 1-hour durations together |
| Cache reads | `cache_read_input_tokens` | Input served from the prompt cache |
| Generated | `output_tokens` | Tokens the model produced for the dream |

The first column is labeled "Uncached input" because a plain "Input" label would suggest a total, and `input_tokens` leaves out both kinds of cache traffic. Cache writes take a single column because the field merges the two durations.

**Refresh behavior.** While `status` is `running`, the dream is still reading inputs and writing its result, and `usage` updates along the way. The panel marks such rows "in progress" and overwrites the stored counts with the latest values on every poll.